Interactive connectors (MCP Apps) are tools that users open and interact with inside a Claude conversation. Anthropic's announcement dated January 26, 2026 states that they are available in Claude on mobile, web and desktop. The plans covered are Free, Pro, Max, Ultra, Team and Enterprise. They are also available on Claude Cowork.